A contractor maintaining a Claude agent for a property manager's tenant portal knows the API has summarized the conversation, but her program's copy still holds hundreds of old turns. She needs to know where to cut.

Anthropic recommends mirroring server-side compaction (beta) on the client. When the response reports that compaction occurred, drop everything before the compaction marker from the local messages array before the next turn. This keeps client and server views aligned and lets a rolling screenshot buffer keep working. Anthropic's May 13, 2026 example:

```python
def truncate_to_last_compaction(messages, response):
    context_mgmt = getattr(response, "context_management", None)
    if not context_mgmt or not context_mgmt.get("applied_edits"):
        return messages

    compaction = next(
        (e for e in context_mgmt["applied_edits"] if e["type"] == "compact"),
        None,
    )
    if compaction is None:
        return messages

    keep_from = compaction["message_index_after_compaction"]
    return messages[keep_from:]
```

The function looks in `applied_edits` for the entry whose type is `"compact"`, reads its `message_index_after_compaction`, and keeps messages from that index onward. Without such an entry, the list is returned unchanged.